**After a codegen update in anthropic-sdk-csharp: the sequence of events**

Much of Anthropic's official C# SDK is generated from the OpenAPI spec. This timeline traces what happens to the service tests when the generator's output changes, following the repository's CLAUDE.md guide.

**Before the update.** Some generated `*ServiceTest` methods have a `[Theory] + [AnthropicTestClients]` wrapper in a `*MultiClientTest` class. Those methods run against every client flavour and carry no `[Fact]` of their own. Unwrapped methods still have `[Fact]` and run a single time against the default client. Methods for endpoints that the mock can't serve are marked `[Fact(Skip = …)]`.

**When the update lands.** Codegen re-adds `[Fact]` to the methods that it regenerates.

**At the next test run.** `GeneratedTestConformanceTest` prints a warning about the re-added attributes but does not fail, so a passing run does not show that the cleanup was done.

**During cleanup.** The contributor re-strips `[Fact]` from the wrapped services. Unwrapped methods keep the attribute, and the skipped methods stay as they are.

**At commit time.** The repository's `.cs` files use CRLF line endings, and LF files occasionally arrive through codegen. Fixes of that kind are formatting-only churn, which gets its own commit. The pull request holds one logical change against the current default branch, because big mixed ones tend to be returned for splitting.

**In the pull request description.** A good description covers what was wrong (a brief before/after helps), what changed, and the grounds for confidence, meaning the failing-then-passing test plus any manual checks. It also flags behaviour changes and whatever remains unverified.